Reviewing a colleague's pull request, a platform engineer named Tom needs to know which fields of the agent-memory container can be written in configuration and which can only be read back.

The pull request uses `anthropic_beta_memory_store`, the Anthropic Terraform provider's resource for a memory store, a named container for agent memories. Besides the required `name`, it accepts four optional arguments: `betas` (List of String), `deletion_protection` (Boolean), `description` (String) and `metadata` (Map of String).

Four further attributes are read-only, all of them strings: `archived_at`, `created_at`, `id` and `updated_at`. If Tom finds one of those four assigned a value in the resource block, it doesn't belong there. The colleague may set any of the four optional arguments or leave them all out.